**What is Claude supposed to do if I name a wallet or asset for a TRES ledger link but don't know its ID?**

Look it up first. Many multi-select filters in TRES Finance ledger URLs take IDs: `internalAccounts`, for instance, needs the numeric database ID of an organization-owned wallet, and `assets` needs asset IDs. When the exact ID is unknown, the `tres-ledger-link` skill in the TRES Finance plugin for Claude Code tells Claude to query the BFF through the `execute` MCP tool before building the link. The skill explicitly forbids guessing. It warns that a wrong filter value silently produces a broken or empty view.